Access auditing for Enterprise Frontier Safeguards (EFS), a beta feature of Claude Platform, uses logs that the organization itself holds. Those logs cover two resources: the Amazon S3 bucket that serves as customer-owned storage, and the customer-managed key, an optional encryption key that the organization creates in its own key management service and registers with Anthropic. Reading the logs shows which callers reached each one. If a caller turns up that isn't one of the expected identities, the organization should contact its Anthropic account team.